**Reading a block's type as an enum or a string in C#**

Comparing against `"tool_use"` was how v12 of the Anthropic C# SDK for the Claude API identified a content block, because union `Type` properties were `JsonElement` values. Version 13 offers a typed comparison, and `Raw()` gives the underlying string, including values that lack an enum member.

```csharp
// v12
if (block.Type.GetString() == "tool_use") { }

// v13
if (block.Type.Value() == ContentBlockType.ToolUse) { }
```

Variant classes are the exception: `TextBlock.Type` remains a `JsonElement`. On unions, `ContentBlock.Type`, `RawMessageStreamEvent.Type`, and `Name` or `Command` properties like `BetaMemoryTool20250818Command.Command` become `ApiEnum<string, T>`.